An informatics fellow sees negated symptoms showing up as real ones in her extraction results. Her first idea is to improve how mentions are found in the text.

The failure-modes file of Anthropic's clinical-note-extract skill, in the anthropics/healthcare repository, points elsewhere. It calls this error assertion flattening, as when "No chest pain" is extracted as chest-pain-present, and describes it as "a labeling problem, not a detection problem." By the file's account, the extracting model usually finds the negated or hypothetical mention and then reports it under the wrong polarity, that is, as affirmed when it was denied or conditional.

The fix it gives is a fixed assertion taxonomy, defined in `assertion-classes.md`, which forces the distinction. The skill's records label findings on three axes, `presence`, `temporality` and `experiencer`, following the ConText/ShARe model.